An on-call engineer at a logistics company gets paged because checkout requests have slowed down. Her services already send telemetry through OpenTelemetry into the team's honeycomb.io account, and she would like to look into that data from a conversation with Claude instead of switching between windows.

The Honeycomb connector fits this need. It is listed in the Claude marketplace with the description "Query and explore observability data and SLOs," where SLOs are service level objectives. The connector lets Claude query and explore the observability data held in a user's honeycomb.io account. That data can come from OpenTelemetry or from dozens of other sources, so her existing telemetry falls within its scope.

To set it up, she opens the Honeycomb listing at claude.com/marketplace/plugins/honeycomb-connector and selects "Add to Claude."